A sweep for all Claude Platform user profiles under an open restriction or ban takes a list request with two filter values sent together, `enforcement_status[]=restricted` and `enforcement_status[]=banned`. Claude Platform on AWS is a caveat, as actions aren't always reported in its enforcement fields. When the question concerns just one end customer whose `uprof_` ID you have, retrieve that profile instead with `GET /v1/user_profiles/{id}`.